**Q: When a task crashes halfway and I hit Try again, will Claude redo everything and post my message twice?**

Claude Desktop v20.10192.0 (2026-12-29) addressed that case. With that release, when you pressed Try again after an error or a crash in a task on your computer, Claude was told not to repeat what it had already finished. A message that it had already posted was the example given.

The same version brought a second improvement for tasks that run into trouble. If a command ran out of time in a task, Claude saw what the command had printed until then, so the partial output was available to it as it went on with the work.